**Resumable Messages: model table**

Resumable Messages, a Claude Platform beta (header `resumption-2026-10-08`) under which a request can pause with or without streaming, supports fourteen models across five families. Opus has four supported IDs, Fable, Mythos and Sonnet have three each, and Haiku has one.

| Family | Model IDs |
| --- | --- |
| Fable | `claude-fable-5`, `claude-fable-5-1`, `claude-fable-5-2` |
| Mythos | `claude-mythos-5`, `claude-mythos-5-1`, `claude-mythos-5-2` |
| Opus | `claude-opus-4-8`, `claude-opus-5`, `claude-opus-5-5`, `claude-opus-5-6` |
| Sonnet | `claude-sonnet-5`, `claude-sonnet-5-5`, `claude-sonnet-5-6` |
| Haiku | `claude-haiku-5-5` |